The Flexpa connector for Claude is meant for reviewing one's own health records. Its Claude marketplace listing sets two limits on that purpose: the connector is not a clinical decision-making tool, and it does not provide medical advice. A user can ask Claude about what appears in their own record through Flexpa, within those stated limits.